**Nobody set a thinking option in that 134-task coding benchmark, so thinking was off, wasn't it?**

It was on. Anthropic's internal benchmark of 134 repository coding tasks, run on Claude Managed Agents from October 21 to 23, 2026, set no thinking option, so thinking ran at its default: on, with the model choosing when to think. The configurations were Claude Opus 5.5 alone and Claude Opus 5.5 with Claude Haiku 5.5 subagents. Effort, the setting that trades intelligence for latency and cost within a single model, was varied: Claude Opus 5.5 ran alone at `medium` and at `low`. Since `medium` is the default effort level for Claude Opus 5.5, the run at `medium` shows that model at its default effort with default thinking.